**Is the Windows tunnel setup a different stack, or do I end up with what my Linux colleague has?**

You get the same proxy config and the same Compose file. The MCP tunnels quickstart for Claude Platform (research preview) changes only how PowerShell writes them. The proxy config uses an `@"..."@` here-string (a multi-line string) containing `$env:TUNNEL_DOMAIN`:

```powershell
@"
listen_addr: ":8080"
tunnel_domain: $env:TUNNEL_DOMAIN
tls:
  cert_file: /data/tls.crt
  key_file: /data/tls.key
routes:
  echo: http://hello-mcp:9000
"@ | Set-Content -NoNewline -Encoding ascii -Path config/mcp-proxy.yaml
```

The Compose services go inside a single-quoted `@'...'@` here-string instead, piped to `Set-Content -NoNewline -Encoding ascii -Path docker-compose.yaml`. Both files use the `-NoNewline` and `-Encoding ascii` flags.